**Q: My Linux bot keeps failing somewhere around joining a Zoom Video SDK session, and all I get is a number. Which errors does the Zoom plugin's example know how to explain?**

The session-join example in the Zoom plugin (anthropics/knowledge-work-plugins) implements `onError(ZoomVideoSDKErrors errorCode, int detailErrorCode)` in its `BotDelegate` class. It always prints both codes, then switches on `errorCode` to add a message for five common errors:

- `ZoomVideoSDKErrors_Auth_Error` prints "Authentication failed - check JWT token".
- `ZoomVideoSDKErrors_Auth_Wrong_Key_or_Secret` prints "Wrong SDK key or secret".
- `ZoomVideoSDKErrors_Session_Join_Failed` prints "Failed to join session".
- `ZoomVideoSDKErrors_Session_Need_Password` prints "Session requires password".
- `ZoomVideoSDKErrors_Session_Password_Wrong` prints "Wrong session password".

Any other error falls to the `default` case, which adds nothing beyond the two printed codes.